**Getting an organization's policy to apply on an SSH host again**

A host's own Claude Code managed settings can replace the policy that Claude Desktop sends to a Code session over SSH, and Claude Desktop (3.6556.1 or later) can then warn that the policy isn't fully applied. The repair depends on where those settings come from. If a `policyHelper` provides them, the missing limits have to be added to what the helper returns. Otherwise the admin sets `parentSettingsBehavior` to `"merge"` in them, a change that reaches all applications that start Claude Code under those settings. A session still showing the warning confirms a passing check with the line "Your organization's policy applies on `<host>` again."